No shared cookie, no shared password, no installation and no hosting: these are the claims Taplio makes about how its Claude plugin reaches LinkedIn. The connection instead goes through the user's own Taplio account, with LinkedIn linked to it. Taplio's marketplace listing rules out one approach in so many words: "It is not a scraper driving a hidden browser."